The Reconciliation Poller is a recovery component in the High-Volume Meeting Platform design of the partner-built Zoom plugin for Claude. It runs on a schedule and repairs the projection, the system's event-built view of meeting state, when lifecycle events are missing. It fits the pattern's fifth core rule, which says to reconcile state from the Zoom REST API whenever event delivery is delayed or incomplete.